**Q: My teammate clicks file paths in Claude Code's replies and the file shows up right next to the chat. When I try it, nothing happens. What am I missing?**

That feature is click to view, which Claude Code 2.1.335 added on December 3, 2026. Clicking a file path in a reply or in a tool row shows the file beside the chat, at the line the path names.

It came with several conditions, so check each one:

- Claude Code is in fullscreen mode.
- You are running it outside VS Code.
- You are working in a git repository.
- The window is 110 columns or wider.

If all of those hold, run `claude --version` to check that your installation is 2.1.335 or later.